One-to-one direct messages (DMs) with Claude Tag handle a registered GitHub Enterprise Server host differently from channels. In such a DM, Claude reaches the host's repositories through the sender's own GitHub Enterprise account. The repository grants in a bundle, which decide what Claude can use in channels, are not the access path in this case.